**Why some writes under `/mnt/memory/` fail and others persist**

A Claude Managed Agents agent that tries to create `/mnt/memory/todo.md` gets a failure, since the parent directory is mounted read-only. Saving the file inside a writable store's mount, such as `/mnt/memory/demo-memory/`, sends it to that memory store (beta, persistent document storage) and keeps it in sync for other sessions sharing the store. On self-hosted sandboxes that happens only when the worker syncs. The agent performs these operations with the file tools of the standard agent toolset. On Amazon Bedrock there is no such mount, and memory tools run by the service provide access.